Someone who wants to use Adobe's creativity and productivity capabilities inside a Claude conversation can add a plugin that spans nine Adobe products: Acrobat, Photoshop, Lightroom, Illustrator, Firefly, Premiere, Adobe Express, InDesign, and Stock. The Claude marketplace lists it under the name Adobe with the line "Design, combine, and edit with Adobe pro tools", and its description calls it Adobe for Claude.